Priya, a finance analyst, needs a month-end forecast of what her company spends on Claude in Slack, and she has been asking team leads for estimates and typing them into a spreadsheet. Claude Tag, which runs Claude in Slack, already reports these numbers at `claude.ai/analytics/claude-tag`, the Claude Tag section of the Analytics dashboard.

For the period she picks, the page shows total spend, projected month-end spend, spend by channel with a CSV export, DM versus channel spend, spend by kind of work, and any promotional credit. Billed figures appear after her organization's discount, so she doesn't subtract it herself. The CSV export replaces her hand-typed channel totals.

The dashboard refreshes once a day, so its figures are not live. To open it, Priya needs permission to view her organization's Analytics dashboard.